**Worked example: partial output arrives after a truncated response**

An agent on the Claude Messages API uses async tools, which let it answer slow calls with a `tool_result` marked `status: "running"` and send output later. Two jobs exist: a build (`toolu_01`), started earlier in the conversation, and a test run (`toolu_02`), just started. The last `user` message contains only the test run's first running result:

```json
{
  "role": "user",
  "content": [
    { "type": "tool_result", "tool_use_id": "toolu_02", "status": "running", "content": "Job 12 started" }
  ]
}
```

Claude's reply hits `max_tokens` in the middle of a tool call, and the agent drops it, so this message still ends the history. Two things then happen.

**The build finishes.** The message has no block for `toolu_01`, so the agent adds the final build result next to the existing block. A running result for the build would have been added the same way.

**The test run emits 40 lines but isn't done.** The message already holds this call's first running result, and output doesn't go in that kind of block. The agent leaves it alone and chooses between two paths:

- Keep waiting, and include the 40 lines in the final test result.
- Send the request again, let Claude respond, and then deliver the lines as a late result, which gets them to Claude sooner.

On the second path, the 40 lines carry a small overhead. The API adds short text to running and late results and counts it as input tokens, with one or two tokens for every output line in a late result: about 40 to 80 here. The agent doesn't write or parse that text.